**Q: I saw something called LinkSquares on the Claude marketplace. What is it, and what would I use it for?**

LinkSquares is a plugin listed on the Claude marketplace at claude.com/marketplace/plugins/linksquares. Its listing sums up its job as automating legal intake and contract intelligence. The listing names three activities that you can carry out directly from Claude: creating agreements, managing legal requests, and searching your contract data. Each activity has matching names in the plugin's tool list, such as `create_agreement`, `list_legal_requests` and `search_documents_public`. The marketplace page has an "Add to Claude" link for the plugin.